**Beta batches in PHP: different API?**

*Need to pass betas with a Claude Message Batch. PHP SDK. New method names to learn?*

No new names. `$client->beta->messages->batches`, the beta namespace for Message Batches in the Claude API PHP SDK, mirrors the names on `$client->messages->batches`. What it adds is a `betas:` argument, accepted by both `create()` and `resultsStream()`.

```php
$batch = $client->beta->messages->batches->create(
    requests: [['customID' => 'req-1', 'params' => [...]]],
    betas: $betas,
);

// once processingStatus === 'ended'
foreach ($client->beta->messages->batches->resultsStream($batch->id, betas: $betas) as $entry) {
    echo $entry->customID, "\n";
}
```

In this example `$betas` stands for the betas value you want to send. As on the non-beta namespace, results come from `resultsStream()` and you match them on `$entry->customID`.